The log validator for a cruise ship concierge app started failing. It expected each of Claude's tool lookups to contain a single field and to return a handful of matches, but one lookup carried an extra number.

That number is `limit`, an optional part of the input to the Claude API's tool search tool. Without it, a search returns no more than 5 matching tools. Claude can change the cap by including an integer from 1 to 10,000 in its own search input:

```json
{ "pattern": "weather", "limit": 10 }
```

This example uses the regex variant, `tool_search_tool_regex_20251119`; with BM25 the search text sits in `query`. The value is a ceiling on how many matches come back. The developer updates the validator so that `limit` may be present or absent in the `input` of a `server_tool_use` block. Tool search supports Claude 4.5 and later models, including `claude-opus-5-6`.